# Four Mistaken Beliefs About Finishing a Claude API Latency Search

A measured latency search tests many speed changes to a Claude API workload on an eval, comparing them with the current setup (the baseline) and choosing two results. Its last steps are easy to misread.

**"Hitting the target means no more runs."** Meeting the target ends the searching, but the closing stages remain: picking the two results, removing each kept change once and the final re-run. They also run when the plan is complete or when only the held-back budget or time is left. The user saying stop is the single case that skips them; nothing further is billed and the report covers what stands.

**"A change left out of the combinations is gone for good."** The passes that remove kept changes from a result, which are the passes the result itself runs in, also add each left-out change once, along with each change that has not yet met the eval. An addition that helps becomes part of the result, and the check is then repeated once on the new result.

**"Shares should total the whole gain."** A share is how a result's seconds, quality and cost per task move when one change alone is removed. Because changes interact, the shares may add up to something other than the result's gain over the baseline.

**"The winner can be committed as soon as it is known."** While the search runs, settings live in the test runner or behind a flag. The user picks a result, and its changes then arrive as uncommitted edits, one change at a time, or as one patch file per change when the user is away. A commit needs the user's word. After cutover, the production timing logs still have to be checked at the chosen percentile.